**Preprocessing in a RAG pipeline**

Preprocessing is the part of a retrieval-augmented generation (RAG) pipeline that happens ahead of time, before any user has asked a question. In Claude Academy's "Building with the Claude API" course it covers three steps: chunking the document, generating an embedding (a list of numbers) for each chunk, and storing those embeddings in a vector database. The pipeline then pauses. Embedding the query, finding similar embeddings and sending the final prompt to Claude run only when a user submits a query.